**I grouped our Claude usage by API key and by workspace, and some rows still come back `null`. Is data missing?**

No, `null` has a meaning there. In the Claude API's legacy Messages usage report (`GET /v1/organizations/usage_report/messages`), these fields can be `null` even when you group by them. `api_key_id` is `null` when the request did not use an API key, as with usage in the Claude Console or from most Claude Managed Agents sessions. `workspace_id` is `null` for the default workspace. `account_id` is `null` when no user account made the request. Each field is also `null` whenever `group_by[]` does not include it. The endpoint is part of the legacy Usage and Cost API, and new integrations should use `GET /v1/organizations/analytics/usage`.